**Troubleshooting: a 400 error from the MCP connector on Claude Opus 5.6**

*Symptom.* A Messages API request that uses the MCP connector, which declares MCP servers in `mcp_servers` and refers to them in `tools`, worked on the previous model. After the switch to Claude Opus 5.6, it returns a 400 error. This can follow a migration from Claude Opus 5.5, Opus 5, Opus 4.8, Opus 4.7, Opus 4.6, Opus 4.5, Opus 4.1, Sonnet 5.5, or Sonnet 5.

*Likely cause.* Claude Opus 5.6 rejects some server names. One example is `localhost:8080`, which contains a colon. A short name built from ASCII letters, digits, hyphens, and underscores, such as `example-mcp`, can stay as it is.

*Diagnosis.* For a name outside that pattern, send a test request to Claude Opus 5.6. When the name is rejected, the 400 error gives the naming rules.

*Fix for new conversations.* Give the server an acceptable name in two places:

- `mcp_servers`, which is `mcpServers` in Java and PHP, `McpServers` in C#, and `MCPServers` in Go
- `tools`, which is `Tools` in C# and Go

*Fix for a conversation already running.* The history holds `mcp_tool_use` blocks from earlier turns, and each one records the server in its `server_name` field. Make the two renames above, then change `server_name` on every `mcp_tool_use` block that you send back. The field is `serverName` in Java and PHP and `ServerName` in C# and Go. Because this step edits earlier turns, you might need to drop the blocks that fail afterward.